**Pairing session: three puzzling turns in a cached Claude conversation**

Two engineers are reading logs from a service on the Claude Messages API. It uses cache diagnostics, which compares each request with the previous one, and every turn below sent a real `previous_message_id`.

**Noor:** Turn 4 and turn 5 both show `diagnostics: null`. Are they the same situation?

**Felix:** Not until you look at `usage.cache_read_input_tokens`. On turn 4 it's high, so the cache hit and we're done. On turn 5 it's zero. The two requests matched, but there was no cache entry for turn 5 to read.

**Noor:** So I shouldn't go hunting for an edit in our prompt.

**Felix:** Right. There are two candidates. Either the entry expired before turn 5 arrived, or the prompt is under the minimum cacheable length.

**Noor:** Turn 6 has a `cache_miss_reason` of type `messages_changed`, yet the cache reads are high. That looks contradictory.

**Felix:** It's rare, but consistent. Something changed late in the prompt, and a `cache_control` breakpoint placed earlier still hit. We should fix it, though the impact is low.

**Noor:** And if the reads had been low or zero?

**Felix:** Then it's the plain case for any `*_changed` type: the request changed, and we fix the cause that `type` points to. For `messages_changed`, an earlier entry in `messages` was altered, reordered or removed, so we would treat the history as append-only and send assistant `content` and tool results back verbatim.

**Noor:** Then turn 5 gets the two checks, turn 6 goes on the backlog, and turn 4 needs nothing.